The container named `migrate` creates the database tables for self-hosted Claude Managed Agents in the Docker Compose stack, which is for development and not for production. It is a one-time container, and the server starts only after it has exited with status `0`. A server that never comes up may therefore be held back by it. Read the container's output with:

```bash
docker compose logs migrate
```